**Why one good test summary is not enough to ship a Claude legal prompt**

Production readiness takes more than a prompt that handled one sublease agreement well. Most prompts need rounds of testing and optimization, and those rounds need a measure of summary quality. The measure starts from defined success criteria and applies both numeric scoring and qualitative judgment in a consistent process. Human evaluation, LLM-based grading, contextual embedding similarity, BLEU scores and ROUGE scores can all contribute, and a team picks the ones it wants. Together they make up a strong empirical evaluation, which is the basis for optimizing a legal summarization prompt on the Claude API.